While filling in a configuration file for her lab's Zoom chat app, a research software engineer named Aoife has three blanks left: the app's identifier, its secret, and the identifier for the Zoom account. She would like to find them without hunting through every menu.

All three sit in one place. According to the Team Chat setup guide in the Zoom plugin from Anthropic's knowledge-work-plugins repository, the Client ID, Client Secret and Account ID are under **App Credentials** → **Development**. The Client Secret is shown after clicking "View".

In the guide's `.env` file for a chatbot, the three values go into these variables:

```bash
ZOOM_CLIENT_ID=your_client_id_here
ZOOM_CLIENT_SECRET=your_client_secret_here
ZOOM_ACCOUNT_ID=your_account_id
```

Aoife opens that page, clicks "View" for the secret, and copies each value across.